**Two Engineers Plan a Compliance API Integration**

**Priya:** I've read through the endpoints. What is left to decide?

**Tomas:** Three things that the endpoints don't settle for us. First, how we consume the Activity Feed. Second, how our output correlates with the SIEM, the security information and event management system. Third, where long-term copies of activity and content live.

**Priya:** Start with consumption. What are the options?

**Tomas:** The feed supports two patterns. Window polling asks periodically for a time range bounded by `created_at.gte` and `created_at.lt`. Cursor-driven incremental reading saves a cursor from one response and sends it with the next request.

**Priya:** Does one return richer data?

**Tomas:** No. The `Activity` objects are identical. What changes is the state that our client persists between calls.

**Priya:** Our export job runs nightly on workers that keep nothing between runs.

**Tomas:** That describes the case for window polling: a fixed schedule and a preference for stateless workers. The third condition is that we can tolerate replaying or overlapping windows. Can we?

**Priya:** Yes, the loader handles repeats. The monitoring team has different needs, though. They want events as soon as possible.

**Tomas:** Then cursors suit them. Cursor-driven reads are the choice when you want the lowest latency between an activity occurring and your pipeline ingesting it, and when you'd rather not re-read pages that were already drained. They need one thing our workers lack, which is a durable place to persist the cursor between runs.

**Priya:** They have a database for that.

**Tomas:** So the nightly export polls windows and the monitoring reader keeps a cursor. Both can share the code that handles `Activity` objects.